# Troubleshooting: Remove Workspace From Service Account (Claude API)

This entry covers `DELETE /v1/organizations/service_accounts/{service_account_id}/workspaces/{workspace_id}`, the call that removes a service account from a workspace.

**The call does not work with an Admin API key.**
Admin API keys are not accepted on this endpoint. Send an OAuth access token that has the `org:admin` scope as the bearer value in the `Authorization` header.

**The response is HTTP 400.**
Check whether the workspace named in the path is archived. A DELETE that targets an archived workspace returns 400.

**The response is HTTP 403.**
Open the response body and look at `error.details.error_code`. The endpoint has one error code of its own, `sandbox_egress_restricted`, which arrives with status 403 in that field.

**The response is 200, but the service account is still a member.**
See whether the workspace is the default workspace. A membership there can be implicit, as opposed to being recorded in an explicit membership row. Deleting the implicit membership is a no-op: the API answers 200 and the membership persists. A 200 alone therefore does not prove that the service account was removed.

**The error is none of the above.**
Like any method of the Claude API, this endpoint can also return the API's general HTTP errors, so error handling should not assume that the archived-workspace 400 and the `sandbox_egress_restricted` 403 are the only failures.